For years a parking-payment app sorted its tickets with keyword rules, and its scorecard dates from that time. The developer who is moving the sorting to the Claude API wonders whether to throw the scorecard away or keep it unchanged.

Success criteria for Claude ticket routing come in two groups, so the better move is to keep what still applies and add a second list. One group might be useful whether or not a large language model (LLM) does the routing. It includes routing accuracy (tickets assigned correctly on the first try), rerouting rate (tickets that need reassignment) and cost per ticket. The other group holds the standard criteria for LLM-based routing. Examples are classification consistency (similar tickets classified alike over time), edge case handling (accuracy on unusual or complex tickets) and explainability score (human ratings of Claude's explanations for its decisions).